# Questions and answers: when must a Claude Tag credential update carry the secret?

These answers concern the Claude API's beta Update Bundle Credential endpoint, which edits a secret that a Claude Tag Bundle holds for an outside service.

**What is the general rule?**
Include the secret if the update changes a setting in `auth`, or if it lets the credential match requests that it did not match before. Adding an entry to `allowed_hosts` for a host that was not yet covered is an instance of the second case.

**Which field is the secret for a Google Cloud credential?**
For type `gcp_service_account_key` it is `key`, a string holding the service account's JSON key file. It becomes mandatory when another `auth` field changes or when the matching widens.

**And for a signed-JWT credential?**
For type `oauth2_jwt_bearer` it is `private_key`, an RSA private key that is unencrypted and in PEM format. The same two conditions make it mandatory.

**Can I read the stored value back and resend it?**
No. The API never returns `key` or `private_key`.

**Does shortening the JWT lifetime count as an `auth` change?**
Yes. `jwt_lifetime_seconds` is a field of `auth` that sets the number of seconds each JWT stays valid, anywhere from 1 to 3,600. Sending null resets it to 300. This body changes it and supplies the key:

```json
{
  "auth": {
    "type": "oauth2_jwt_bearer",
    "jwt_lifetime_seconds": 120,
    "private_key": "<PEM text of the RSA private key>"
  }
}
```

**Is there a caution about sending a new private key by itself?**
There is one. The credential keeps its current `token_endpoint`, the HTTPS URL that exchanges the JWT for an access token, so check that URL first.